`max_tokens` on a structured-output request to Claude Opus 5.6 or Claude Sonnet 5.6 should be about twice the output you expect. The margin is needed because output that the Claude API does not return can still count toward the limit. Idle timeouts on a streaming client need slack too: structured outputs, which hold a response to a JSON schema, stream in larger pieces, and pings can come 30 seconds apart during a long pause.